**Stored memories changing while an agent shows `paused`**

Forty minutes after you pause an agent on a self-hosted Claude Managed Agents server, its memory store could still receive a new write. That falls inside a window of up to an hour that the pause doesn't close. Complete every sandbox stop step, skipping none, and audit memory changes to see what was written. The credential that permits these memory store writes is the worker's token.